**Pointing Claude Desktop on 3P at a self-hosted gateway by hand**

An organization running LiteLLM, Portkey or an in-house proxy can make it the inference provider for Claude Desktop on third-party (3P) by writing the configuration keys itself. Three things are needed. The gateway's address goes in `inferenceGatewayBaseUrl`. A credential goes in a credential key, for example `inferenceGatewayApiKey` for a static API key. The provider choice is made by giving `inferenceProvider` the value `gateway`.